**Reproducing a Capabilities guide's experiments**

Reproducing the examples and experiments of a guide in the `capabilities` directory of anthropics/claude-cookbooks takes code, data, and evaluation scripts, and each guide ships with all of its own because the guides are self-contained. To begin, the developer picks a guide, such as "Summarization with Claude", and goes to that guide's directory. The instructions to follow from there are in the file named `guide.ipynb`.